**Token login to the database plus `ssl` and `channel_binding=require`: anything to change?**

*Our self-hosted Claude Managed Agents servers sign in to the database with a token. The connection string has an `ssl` parameter and `channel_binding=require`. Safe to carry over to the new release?*

Both need attention, or the upgraded server won't start. For TLS, use the `sslmode` parameter instead of `ssl`. For channel binding, delete `channel_binding=require`, because your login uses a token. That deletion is required for any login method besides a SCRAM password, so a string that does log in with a SCRAM password isn't affected by it.

These two rules apply whichever release you upgrade from. Go through each connection string in your database settings and edit it in the new release's files.